**Fixed, skipped, or no change needed in a Claude Code findings list**

Three labels show what became of each review finding: fixed, skipped, and no change needed. Claude Code applies them to an updated findings list, which appears after Claude addresses findings later in the session and reports them a second time. This tracking concerns `/code-review` findings in a host application that requests the list, such as the desktop app, where Claude reports through the `ReportFindings` tool.